"How many tokens should I let it reason for?" asks a developer whose garden planner runs on Claude Sonnet 5.6 (`claude-sonnet-5-6`). Quick watering tips need little depth, and full crop rotation plans need more.

Claude Sonnet 5.6 uses adaptive thinking, in which Claude decides when and how much to think. In that mode the Claude API has you steer depth with the `effort` parameter, and a token budget plays no part. `effort` goes inside `output_config`. The five levels, from least thinking to most, are `low`, `medium`, `high`, `xhigh`, and `max`. Support for `xhigh` and `max` depends on the model, so confirm it before sending either.

With the Python SDK, the planner can pick a level per feature:

```python
import anthropic

response = anthropic.Anthropic().messages.create(
    model="claude-sonnet-5-6",
    max_tokens=16000,
    output_config={"effort": "medium"},
    messages=[{"role": "user", "content": "Plan a three-year rotation for four beds."}],
)
```